`flatten_asm` in the instrument-data-to-allotrope flattening guide (bio-research plugin, anthropics/knowledge-work-plugins) converts nested ASM JSON into a flat table and takes its instrument details from the `device-system-document` inside the technique's aggregate document, held in `agg_doc`. The ASM field `device-identifier` becomes the column `instrument_serial_number`, and `model-number` becomes `instrument_model`:

```python
device = agg_doc.get("device-system-document", {})
device_info = {
    "instrument_serial_number": device.get("device-identifier"),
    "instrument_model": device.get("model-number")
}
```